**Questions and answers: the `claude-md/` directory of anthropics/claude-code-playground**

*Where is it, and what sits beside it?*
Its path in the GitHub repository anthropics/claude-code-playground is `claude-code/claude-md/`. The parent directory, `claude-code/`, shows how people on the team configure Claude Code, with one kind of setup per subdirectory. The siblings are `hooks/` for hook examples, `settings/` for `settings.json` examples, `workflows/` for end-to-end personal setups, and `mods/` for plugins that change what Claude Code does or draw their own UI.

*What does it contain?*
It gathers `CLAUDE.md` files, the instruction files that form one kind of Claude Code setup. They are real files that people on the team use.

*How is it organized?*
Each file gets a folder to itself.

*Are the files identical to the originals?*
Not necessarily. In the words of the directory's README, "Files are scrubbed of anything project-internal before they land here, so some may be lightly edited from the original." The scrubbing happens before a file is added, and the possibility of light editing applies to some of the files.

*Is there a required format?*
Yes. Each entry follows `_template/README.md`. The README of `claude-code/` applies that template to every entry in the area, together with the pre-flight checklist in `_template/PREFLIGHT.md`.

*Do the files amount to advice?*
They do not. The `claude-code/` README describes its contents as personal setups shared as-is, not recommendations.